**Two steps of access: how Anthropic reaches an EFS bucket and its key on AWS**

Customer-owned storage, part of the Enterprise Frontier Safeguards (EFS) beta, places a bucket, a KMS key and several IAM roles in your AWS account. On Amazon S3, Anthropic's access is easiest to understand as two steps.

The first step crosses the account boundary. IAM roles in Anthropic's AWS account, with names that begin `anthropic-storage-broker-` or `anthropic-review-broker-`, call `sts:AssumeRole` and `sts:SetSourceIdentity`. Their only targets are the setup's own roles in the account that holds your bucket, and the setup files grant those callers nothing more. An AWS organization policy exception that is narrower than account-wide has to permit both calls. Permitting them should be enough, although Anthropic has seen the Claude Console's **Test setup** check pass only with the account-wide exception.

The second step happens inside your account. Anthropic's work in Amazon S3 and AWS KMS runs as the setup's roles, and those roles are principals in your own AWS account. Their KMS permissions cover one key, the one that the setup file creates for the bucket. On `kms:GenerateDataKey` and `kms:Decrypt` there is also a `kms:ViaService` condition for Amazon S3 in the bucket's region. A role can therefore encrypt and decrypt with the key by way of Amazon S3, but it can't do so by calling AWS KMS itself.

Each role's full policy, with every action and condition, is in the CloudFormation template or Terraform file from the Console's **Create in AWS** step. Review that file before running it.